`time_bucket_width` of `1h` caps a Usage and Cost Analytics API report grouped by project or project tag at 3 days, and `1m` caps it at 6 hours. With either width, `group_by[]` can hold at most 1 project tag. Both widths are unsupported once the request also groups by another dimension, such as `model`; `cost_type` and `token_type` aren't counted as another dimension. Project and project tag reports are in beta under `analytics-usage-cost-2026-08-24`.